External Storage requests are the Admin API calls on Anthropic's record of your bucket for customer-owned storage, part of Claude Platform's Enterprise Frontier Safeguards (EFS) beta. On these calls, the `ant` CLI and the Anthropic SDKs (Python, TypeScript, C#, Go, Java, PHP, Ruby, Rust) add `anthropic-beta: efs-2026-10-01` automatically. They also send your credential and the `anthropic-version` header for you. The automatic beta header doesn't extend to workspace requests that set `inference_data_privacy`.